**Q: Where does ralph-loop remember what it's supposed to repeat and how many rounds it has done?**

Both live in one file, `.claude/ralph-loop.local.md`. The ralph-loop Claude Code plugin puts loop state in the YAML frontmatter, which has four fields: `iteration`, `max_iterations`, `completion_promise` and `started_at`. The markdown body under the frontmatter is the prompt that is fed back to Claude on each loop. The sample in the plugin-dev toolkit's `real-world-examples.md` looks like this:

```markdown
---
iteration: 1
max_iterations: 10
completion_promise: "All tests passing and build successful"
started_at: "2025-01-15T14:30:00Z"
---

Fix all the linting errors in the project.
Make sure tests pass after each fix.
Document any changes needed in CLAUDE.md.
```

The round count is the `iteration` field, and the text to repeat is the three lines after the second `---`.